# Decision guide: reviewing a merchant agent with commerce-builder

**Is `/review-commerce-agent` the right command?** It fits when you already run, or are building, a shopping or merchant agent, assistant or chatbot and want it reviewed, or want its latency, cost, UI or safety brought in line with the `anthropics/commerce-agents` reference. The command, part of the commerce-builder plugin for Claude Code, maps the agent, compares it with the reference one row at a time, and converts only the rows you select. For a new agent, `/scaffold-commerce-agent` is the command to use.

**What goes in the decision record?** Step 2 writes the map to the project's `CLAUDE.md`, under `## Commerce agent decision record`. The fields match those of `/scaffold-commerce-agent`: role, language, path and shell, systems behind each backend method, identity and credentials, sessions, marketplace posture, surfaces and renderer modes, flows covered and memory. A shopping agent also records its checkout handoff; a merchant agent records its approval surface and `require_host_approval`. Write down how authentication works, but never a credential. Two other commands, `/add-commerce-flow` and `/author-commerce-evals`, read this record.

**Does your model apply merchant changes itself?** If so, that row differs from the reference. There, merchant writes are staged, subject to guardrails, and applied on the host's mark rather than by the model. The modules are `merchant_agent/changes.py` and `merchant_agent/gates.py`, and the commerce-merchant-operations skill covers them.

**In what order will the rows appear?** Step 3 gives one line per map row and notes those that already match. Evals leads when it applies, because it measures the other rows. The request row follows early: it is config and assembly code, and its effect appears in the next turn's usage. The loop row, the largest, closes the table. The command presents the table, stops, and asks which rows you want converted.